After finishing an OAuth sign-in, the developer of a wedding-planning agent holds an access token, a refresh token, an expiry time and a client ID for Notion's MCP server. He needs to know how to hand them over so that his Claude Managed Agents sessions can edit guest lists.

They go into a vault, Anthropic's managed credential store, as an `mcp_oauth` credential added with `client.beta.vaults.credentials.create(...)`:

```json
{
  "display_name": "Notion (workspace-foo)",
  "auth": {
    "type": "mcp_oauth",
    "mcp_server_url": "https://mcp.notion.com/mcp",
    "access_token": "<current access token>",
    "expires_at": "2026-04-02T14:00:00Z",
    "refresh": {
      "refresh_token": "<refresh token>",
      "client_id": "<your OAuth client_id>",
      "token_endpoint": "https://api.notion.com/v1/oauth/token",
      "token_endpoint_auth": { "type": "none" }
    }
  }
}
```

`display_name` sits at the top level, and everything else nests under `auth`. `mcp_server_url` keys the credential, so the token is injected when the agent connects to that URL. The `refresh` block enables auto-refresh, and `"none"` marks a public OAuth client without a secret.